**Unset console settings don't fall back to the profile**

A setting left blank in the Enterprise Admin Console is not filled in from a device's MDM (mobile device management) profile unless it is among the few keys that Claude Desktop on third-party (3P) still reads from that profile. This is how the app behaves after the user has signed in, on version 2.37337.0 or later, and switched the device from the profile's configuration to the console's configuration.